**Q: How do I test the eval harness itself, rather than the model?**

Run it on inputs whose outcome you already know. The audit checklist in Anthropic's eval-audit-and-sweep skill tells Claude to check whether two such runs have been done. The first uses a known-good model or oracle that should score near 100%. The second uses a random or null baseline that should score near chance. Each failure points somewhere specific: when the oracle doesn't pass, the harness or the grader is broken, and when the random baseline doesn't fail, the grader is too lenient.